**Telling session starts, policy changes and refusals apart**

An administrator reading Claude Code's OpenTelemetry events often needs to separate three moments: a session beginning, its managed settings or policy helper state shifting partway through, and a managed settings policy stopping it. All three arrive as `claude_code.managed_settings_resolved` events, available from Claude Code v2.1.274. The attribute that distinguishes them is `managed_settings.trigger`, which reads `"startup"`, `"change"`, or `"refused"` respectively. A query for `"refused"` won't show every refusal, since interactive sessions in untrusted folders don't send that event.